The elapsed-time technique, a sentence saying time matters plus a clock of elapsed seconds, affected averages on Humanity's Last Exam (HLE) much more than it affected the typical question. For a single Claude Opus 5.5 agent at `medium` effort on the Claude API, average time fell 43% and average cost 37%, because a few very long questions were cut short. A team (a lead agent able to start helpers) saw its typical-question time move by 3% or less, with no clear score change.